**Are Claude's web search and web fetch tools eligible for Zero Data Retention?**

Which versions qualify? I see several type strings.

**Answer:** It depends on the version. The basic versions of these Claude API server tools (tools that Anthropic runs for you) are eligible for Zero Data Retention (ZDR): `web_search_20250305` for web search and `web_fetch_20250910` for web fetch.

The `_20260209` and later versions are different. They add dynamic filtering, which relies on code execution internally, and for that reason they are not ZDR-eligible by default. Moving a tool's `type` from a basic version to a `_20260209` version therefore changes its default eligibility, even though the tool `name` stays the same.